**Concrete uses for the Intercom MCP Server?**

The Intercom listing in the Claude marketplace names four: spotting bugs, shaping the product roadmap, refining messaging and preparing for QBRs (quarterly business reviews). It offers these as examples of how teams across a business, beyond the support team, can bring Intercom customer data into their workflows. The data in question is what the server gives AI tools access to: conversations, tickets and user data from Intercom. These uses are the listing's own description of what the connector is for.